At a university lab, all outbound web traffic has to pass through a proxy server, and the systems administrator is setting up telemetry export for the researchers' terminal coding tool. He also wants to know which background requests he can switch off on the lab's slow connection.

Claude Code 2.0.17 made two relevant changes. First, OTEL, the OpenTelemetry support in Anthropic's Claude Code, gained support for these two proxy variables:

```
HTTP_PROXY
HTTPS_PROXY
```

Second, the release widened what one environment variable covers:

```
CLAUDE_CODE_DISABLE_NONESSENTIAL_TRAFFIC
```

From 2.0.17 onward, that variable disables the fetching of release notes as well. The administrator can therefore point OTEL at the lab's proxy with the first pair, and he should expect that machines with the third variable set will no longer fetch release notes.